Computing the keyed hash behind a Zoom webhook signature in Node.js is done with the `crypto` module, loaded by `require('crypto')`. One chain creates an HMAC using SHA-256 and the webhook secret, feeds it the message built from the timestamp header and request body, and outputs hex:

```javascript
const signature = crypto
  .createHmac('sha256', secret)
  .update(message)
  .digest('hex');
```

The Zoom plugin's REST API authentication guide, part of Anthropic's knowledge-work-plugins repository, places this chain inside a function called `verifyWebhook(req, secret)`. Its return value is true when `v0=` plus the digest equals the `x-zm-signature` header, and false otherwise.